**Q: What are the steps to build a knowledge base for the Claude Customer Support Agent, and where do I find its ID?**

The Claude Customer Support Agent README in anthropics/claude-quickstarts starts in the AWS Console under Amazon Bedrock. Click "Knowledge base" under "More" in the left side menu, then "Create knowledge base". Give it a name; you can leave "Create a new service role" as it is. Choose a source, which is Amazon S3 in the README's example, and on the following page choose a location. Pick your preferred embedding model, where the example uses Titan Text Embeddings 2. Select "Quick create a new vector store", then confirm and create the knowledge base. Its ID appears in the knowledge base overview.